An IT administrator has been asked to approve a tool that would let Claude read from and write to company systems. Before agreeing, he wants to know whether access can be limited in detail and whether there will be a record of what was done.

For CData Connect AI, a hosted platform that links Claude to enterprise data sources, the Claude marketplace listing names three controls. It says the platform ensures trusted boundaries with enterprise security, granular permissions, and complete audit trails. Granular permissions answer his first question, about fine-grained limits on access. Complete audit trails answer the second, about a record of activity. The exact wording on the listing is "Ensure trusted boundaries with enterprise security, granular permissions, and complete audit trails." These are the listing's statements about CData Connect AI, which he can cite as such in his review.